**LLM graders in an eval of a Claude application**

An LLM grader, also called a model judge, is a language model that scores an application's outputs in an eval, typically against a rubric describing what counts as good. Graders of this kind are convenient and usually reasonable. They have two known weaknesses: they can be gamed, and they can fixate on surface features of an output. For that reason, the person who will rely on the eval of a Claude application should always see graded examples before the rubric is locked in.